**How many requests does minimal Claude tool use take?**

Two requests are enough for the most basic tool exchange with Claude. In the Anthropic Python SDK, an opening `client.messages.create` call yields the tool call, and a later `client.messages.create` call hands back whatever the tool returned. Only one tool is defined, the user sends one message, Claude calls the tool once, and one result comes back. No smaller tool-using program exists on the Claude API, and the pattern is known as single tool, single turn.